The `"drop_block"` value of `prefix_mismatch_behavior` hands a cleanup job to the Claude API. On Claude models with preserved thinking, turns that an application reinserts after compaction at a token threshold (beta) don't keep their thinking. With this setting, the API drops it:

```
prefix_mismatch_behavior: "drop_block"
```

A developer who doesn't use the setting strips the thinking from the reinserted turns in application code.